# Glossary: terms you meet when calling a self-hosted Claude Managed Agents server

**Self-hosted server.** A Claude Managed Agents server reached at its own address. Its API matches the one offered by Anthropic's hosted Managed Agents service, so client code needs a different base URL and a different key.

**Server API key.** The credential that a client presents to a self-hosted server. It takes the place of the Claude API key used with the hosted service.

**Client.** Whatever sends requests from code or a terminal: the official SDK, cURL, or the `ant` CLI.

**Console.** The server's browser interface, where you can create agents and run sessions without writing code. To watch a session there, select **Sessions** and then the session. Sessions begun with the server API key show up for administrators only.

**`ant beta:sessions connect`.** The command that follows a session from a terminal. It takes the session's ID:

```bash
ant beta:sessions connect sesn_011CZkZAtmR3yMPDzynEDxu7
```

**Environment.** One of the two things a session needs an ID for, the other being an agent. The quickstart stack comes with one called `compose-sandbox`, and the Helm charts make one called `default`. Running `ant beta:environments list` prints every environment's name beside its ID. If you run workers of your own, use the ID that the admin CLI printed.

**Worker.** What executes an agent's built-in tools, such as `bash`, for the environment it serves. A call of this kind doesn't normally pause the session. When it waits about 3 minutes without any worker taking it, the session pauses until a worker sends back the result. Your code has nothing to answer in that case, and it should leave its event stream open so the turn can resume.